The AI-Assisted Agent Generation Template in the plugin-dev plugin illustrates its advice to be specific by setting two agent requests for Claude side by side. It labels the first one vague:

```
"I need an agent that helps with code"
```

The second it labels specific, and this version names the input (pull requests), the language and three concrete checks:

```
"I need an agent that reviews pull requests for type safety issues in TypeScript, checking for proper type annotations, avoiding 'any', and ensuring correct generic usage"
```